**`data/tls.key` ownership after manual generation**

`data/tls.key` is the server certificate's private key in the manual Docker Compose install of MCP tunnels on Claude Platform (research preview). `openssl` creates it on the host, so the host user owns it, while the `mcp-proxy` container runs as non-root UID 65532 and reads it through a bind mount. Without the world-read bit, the container cannot open the file. The reference deployment fixes this right after signing:

```bash
chmod 644 data/tls.key
```